A team lead, Devon, is deciding how much review a freshly generated agent project still needs, so he asks what the automatic check at the end of setup covers. The project came from `/new-sdk-app`, the command in the Agent SDK Development Plugin (agent-sdk-dev, in anthropics/claude-plugins-official) that sets up Claude Agent SDK applications.

According to that command, the verifier agents, `agent-sdk-verifier-ts` for TypeScript and `agent-sdk-verifier-py` for Python, check four things: SDK usage, configuration, functionality, and adherence to official documentation. The check produces a verification report, and the work does not stop there. The command's instruction to Claude reads: "Review the verification report and address any issues." Devon can therefore expect Claude to be told both to read the report and to act on what it finds.